Mentions of "HotTable", "data grid" or "handsontable" are among the triggers, or cues for use, of a Claude skill about a JavaScript data grid with spreadsheet-like UX. That grid is Handsontable DataGrid, and any user question about it is the intended occasion for the skill. The Handsontable Skills plugin in the Claude marketplace includes it under the name `handsontable`.